# Incident review (hypothetical): thread errors after adding a second worker pool

**System.** A support bot uses message threads, the Claude Messages API beta that stores a conversation briefly so that follow-up ("continue") requests send only new messages.

**What happened.** The team added a worker pool whose API key belonged to another workspace. Whenever a conversation started in one pool and moved to the other, the continue request failed with HTTP 404 and `error.details.error_code` set to `"thread_not_found"`. The error gave no reason, which is normal for this code.

**Cause.** A thread can be refused when the continuing caller differs from its creator in organization, workspace, user or service account. One API key and one workspace should serve a thread from start to finish. On Claude Platform on AWS, the IAM role or user must stay the same as well.

**Why customers noticed.** The bot had discarded Claude's replies on the assumption that the server held them. No response tells the caller whether its turn was stored, so the application has to remain the source of truth, with every message saved and a replay path present from the first release.

**Fixes.**

1. Each conversation is pinned to the credentials that created its thread.
2. All messages, Claude's included, go into the bot's database.
3. On a 404, the handler reads `error_code` before acting. An unknown model also yields a 404, and that is not a thread error.
4. On `thread_not_found`, the bot sends the saved conversation with `system` and `tools` in a fresh request carrying `"thread": {"type": "create"}`, then continues from the new `id`.
5. When the very next continue fails the same way, the API may be unable to store that conversation (a very large one, for instance), so the bot drops `thread` for it.